**Will a nightly tunnel job keep running after the deprecation?**

An operations engineer at a publishing house, Amara, maintains a nightly job that pulls her organization's MCP tunnels into a spreadsheet. She learns that the call it makes is deprecated and worries that tonight's run will fail.

The job calls `GET /v1/organizations/tunnels` on the Anthropic Admin API. Existing integrations continue to work during the migration window with the header `anthropic-beta: mcp-tunnels-2026-05-19` and the `org:manage_tunnels` scope. If Amara's job sends that header and holds that scope, the deprecation does not stop it while the window lasts.

The allowance is temporary: the endpoint will be removed after the migration window. Amara should plan a move to its replacement, `/v1/tunnels` on the Claude API, which is used with the `anthropic-beta: mcp-tunnels-2026-06-22` header and a WIF token carrying the `workspace:manage_tunnels` scope.